A translation agency is moving its agents onto a terminology MCP server protected by Keycloak. A developer tries to save a new agent that names this server, and the agency's self-hosted Claude Managed Agents deployment refuses.

The order of setup can explain it. Until the deployment's operator has set up their server, the deployment can refuse to save an agent that names the MCP server.

For Keycloak to accept workload authorization grants, each agent needs its own user, and those users are created in two rounds. The Keycloak administrator begins with the agents and subagents that already exist, using IDs and scopes from the operator. Once the operator has set up their server, the administrator repeats the same steps for each new one: add the user, assign its roles, and link it to the agent.